Maren runs operations at a thirty-person company. Requests from sales never seem to reach the product team, and customer complaints vanish somewhere between support and engineering. She wants one place where each team keeps its own way of working while the pieces stay connected.

One candidate is Fibery. Its listing in the Claude marketplace calls it "an operating system for orgs run by nerds" and describes it as a modular work platform where a team builds the tools it runs on. The part that speaks to Maren's trouble is the linking: according to the listing, everything in Fibery can link to everything else, so work never gets lost between teams. A sales request and a piece of product work could be connected to each other in the same workspace.